The join between Claude events and the staff directory drops rows at a ferry operator. Events from the start of a login have no user ID and no `email_address`, so the matching code discards them.

The Compliance API Activity Feed describes people differently before and after sign-in, and `actor.type` says which shape applies:

- `unauthenticated_user_actor`: the action came before sign-in finished, as with `sso_login_initiated`. Fields are `unauthenticated_email_address`, `ip_address`, and `user_agent`.
- `user_actor`: a signed-in claude.ai or Claude Console user acted, or Anthropic ran a process on that user's behalf. Fields are `email_address`, `user_id`, `ip_address`, and `user_agent`.

The fix is to branch on `actor.type` and read `unauthenticated_email_address` for the first kind. Since `user_actor` can include Anthropic-run processes, a matched row is not proof that the person acted.